To keep the plugins enabled for your claude.ai account out of your Claude Code terminal sessions, you can stop both new downloads and the loading of copies already stored in `~/.claude/plugins/synced/`. One Boolean does this in Claude Code v2.1.273 or later:

```json
{
  "syncClaudeAiPlugins": false
}
```

Put it in user, local or managed settings, or in a file passed with `--settings`. The location affects what happens to the existing copies: from user or managed settings, the value additionally makes Claude Code relocate them to `~/.claude/plugins/.trash/`.